At an architecture firm, a developer's reporting script lists organizations, roles and groups through the Compliance API without trouble. Asking for the enforced settings fails, though: each linked organization returns 404 Not Found, even with UUIDs copied straight from the organizations list.

When all requests fail this way, the likely cause is enablement. The effective organization settings endpoint, `GET /v1/compliance/organizations/{org_uuid}/settings`, is switched on per parent organization, separately from the rest of the Compliance API. Working role and group calls therefore don't show that it is available. A parent without access gets the same 404 that an unknown organization would produce. A missing `read:compliance_org_data` scope looks different, because it returns 403 Forbidden.

The step to take when every request returns 404 is to contact the company's Anthropic representative.